**Q: I'm on an earlier TypeScript SDK for Claude on Amazon Bedrock (`bedrock-runtime`). To add a user profile ID, can I set the `body` option to an object containing only `user_profile_id`? I figured it merges.**

It doesn't merge. In the TypeScript SDK, `body` replaces the whole request body, and `MessageCreateParams.FromRawUnchecked()` does the same in the C# SDK. In both, supply every field of the request together with `user_profile_id`, the ID that attributes the call to an end customer. Whichever SDK language you use, leave the other fields as they are. The SDK builds the URL from the body's `model` and, for streaming requests, from `stream: true`, so those values must stay in the body unchanged.